**Design note: output limits and thinking in a long-running Claude API agent**

*Context.* The agent runs a tool loop on the Messages API with adaptive thinking, in which Claude determines whether and how much to think. It uses server tools, the advisor tool and compaction.

*Limits.* We set `max_tokens` as the hard limit on output. It counts thinking and text as one total that Claude doesn't write beyond. Because each request in the loop gets its own limit, `max_tokens` doesn't bound the full run, so we set a task budget as the target for the whole agent loop.

*Monitoring.* We don't alert when `usage.output_tokens` is greater than `max_tokens`. Server tools can cause several model calls inside a single request, which can push the reported count above the limit.

*Visibility.* The interface shows no reasoning, so we set `display` to `"omitted"`:

```json
{"thinking": {"type": "adaptive", "display": "omitted"}}
```

*Advisor tool.* When the advisor tool is listed in `tools`, the request's `thinking` setting governs only the executor. Changes to `thinking` therefore shouldn't be treated as advisor tuning.

*Compaction.* Whether we use the `compaction` field or a `compact_20260112` edit, the call that writes the summary runs with the request's `thinking` setting and within `max_tokens`. We size `max_tokens` with that call in mind.

*Clearing thinking blocks.* Thinking block clearing, configured in `context_management`, needs thinking to be on. With thinking off, the API returns a 400 error, so any code path that turns thinking off also drops the clearing setting.